A call center's systems analyst is building an internal page for managing Zoom Phone alerts. Staff should be able to create an alert, open one to see its details, page through all of them and remove one. He needs the permission behind each action.

The Zoom plugin in Anthropic's knowledge-work-plugins repository includes a granular-scopes reference that lists granular OAuth scopes, the permission strings for each Zoom API endpoint. According to its Alerts table:

- Add an alert setting: `phone:write:alert_setting`
- Get alert setting details: `phone:read:alert_setting`
- List alert settings with paging query: `phone:read:list_alert_settings`
- Delete an alert setting: `phone:delete:alert_setting`

Each is written with an `:admin` or `:master` suffix, as in `phone:read:list_alert_settings:admin` or `phone:delete:alert_setting:master`. The list scope uses the plural `list_alert_settings`, while the other three use the singular `alert_setting`.